**`cacheScope: "private"`**

`"private"` is the restrictive value of `cacheScope` in a Model Context Protocol (MCP) `DiscoverResult`, the answer to `server/discover` in version 2026-07-28. A response marked this way MAY be cached and reused only within the same authorization context. Caches MUST NOT be shared across authorization contexts; a different access token, for example, requires a different cache.

```json
"cacheScope": "private"
```